**Looking past the license fee**

A vendor's license price is only part of what the relationship costs. Implementing the product, migrating to it, training and onboarding people, paying for support and maintenance over time, and eventually leaving (moving data out, terminating the contract) all add to the total. That full figure, the total cost of ownership, is what the cost analysis examines in `/vendor-review`, a skill from the Operations plugin in Anthropic's anthropics/knowledge-work-plugins repository.